`claims`, nested in the `match` argument of an `anthropic_federation_rule`, lets a Claude API rule avoid the token's subject, which GitHub Actions writes in more than one format. With the Anthropic Terraform provider:

```hcl
match = {
  claims = {
    repository_id       = var.github_repository_id
    repository_owner_id = var.github_repository_owner_id
    ref                 = "refs/heads/main"
    event_name          = "push"
  }
}
```

Both variables are strings holding numeric IDs. Get them with `gh api repos/example-org/research-agents --jq '.id, .owner.id'`, substituting your repository's full name; the repository's ID prints first and the owner's second.